# Incident write-up: a tested bucket that a workspace wouldn't take

**Context.** An infrastructure team connected an Amazon S3 bucket as customer-owned storage for Enterprise Frontier Safeguards (EFS), which is in beta. Customer-owned storage keeps a workspace's Sealed Safety Data in a bucket in the customer's own cloud account.

**Timeline**

- On Monday, **Test setup** passed in the Claude Console.
- On Wednesday, a cleanup change edited one of the bucket's IAM roles.
- On Friday, an admin selected the bucket for a workspace for the first time and saved. Anthropic refused it, and a dialog listed the failed checks.

**Cause.** The team had treated Monday's result as final. Anthropic runs the **Test setup** checks a second time when a bucket is first selected for a workspace and saved, so Wednesday's edit was caught then.

**What else can cause this refusal.** A changed bucket setting, a change to the bucket's KMS key, or a changed AWS organization policy has the same effect as the role edit. A refusal can also mean that another Anthropic organization has used part of the setup or, when the roles have fixed names, the same AWS account.

**Resolution.** The team reverted the role and saved again. That save returned a different error, which said only that workspace settings failed to update. The admin confirmed that the bucket was still selected under both **Sealed Safety Data storage** and **Safety Case and Transcript storage**, saved once more, and succeeded.

**Notes for next time**

- Fixing the cause and saving again doesn't apply when "Another organization's External Storage" is the only failed check.
- An error that Anthropic can't check the bucket's setup gets the same confirm-and-save response.
- An unclear cause, or an update error that returns, goes to the Anthropic account team.